A test request that goes through right after a key failure notice isn't proof of a healthy key. On the Claude Messages API, a workspace with a customer-managed encryption key (CMEK) can keep serving requests for up to 1 hour after the key stops working, so resend the request an hour after `external_key.failed`, the organization webhook event (beta). An error tells you more. If your key management service (KMS) refuses Anthropic, you get `cmek_key_disabled` or `cmek_key_network_blocked`. If Anthropic can't reach the KMS, you get `cmek_key_unreachable`.